On Monday morning, an engineering lead notices that something in his team's Claude Platform setup looks different from how it did on Friday. He wants to look only at the weekend's events, and perhaps only at one colleague's actions, without reading everything.

The Claude Platform Compliance API supports this kind of narrowing. It provides an activity feed, which logs security-relevant events across an organization. Admins can fetch activity logs filtered by:

- time range,
- specific users, or
- API keys.

For his question, an admin would query the activity feed endpoint with an admin API key and filter by a time range covering the weekend. A filter on a specific user shows that colleague's activity. The weekend's events are available only if the API was already enabled by then, since logging begins at enablement.